**I've been using the Claude API's regex and BM25 tool search variants, and I'd like to try semantic matching instead. Is there a third built-in variant for that?**

The built-in tool search tool has two variants only: `tool_search_tool_regex_20251119` and `tool_search_tool_bm25_20251119`. For a method that neither provides, such as semantic search or embedding-based retrieval, implement the search on the client side.

Define a custom tool that does the searching. When Claude calls it, run your own retrieval logic and return `tool_reference` blocks, each naming one matching tool, inside a standard `tool_result`. The API expands those references into full tool definitions the same way it does for the built-in search. Each tool you reference still needs a definition in the top-level `tools` parameter, normally with `defer_loading: true`.